An engineer at a video-rendering startup wants an agent's commands to run on the company's own servers. She has started sketching her own loop for driving the agent, believing that running commands locally means rebuilding all of the orchestration as well.

A self-hosted sandbox in Claude Managed Agents (beta) splits the work so that she can drop that plan. In an environment created with `config: {type: "self_hosted"}`, the agent loop stays on Anthropic's side. What moves is tool execution: `bash`, file operations and code all run in a container that her team controls.

The two halves are joined by an outbound-polling worker, which polls outward from her infrastructure for work. Her team therefore supplies the container and runs the worker, and the rendering commands execute on their servers while Anthropic continues to run the loop.